**Q: I'm parsing the response from a Bedrock memory store update. Are `backend` and `created_by` plain strings?**

In Anthropic's example response both are nested objects. For the beta Claude Managed Agents endpoint `POST /anthropic/v1/memory_stores/{memory_store_id}` on Amazon Bedrock, that part of the sample looks like this:

```json
{
  "backend": {
    "type": "managed"
  },
  "created_by": {
    "arn": "arn:aws:iam::111122223333:role/ExampleRole",
    "role_id": "AROAEXAMPLEID",
    "type": "role_actor"
  }
}
```

Here `backend` has a single `type` field set to `"managed"`. The `created_by` object points to an AWS IAM role, giving its `arn`, its `role_id` and a `type` of `"role_actor"`. These are the values from one example, so parse both fields as objects and read their `type`.